`event_start`, which announces a previewed event in Claude Managed Agents event deltas (beta), is emitted at most once for each `event_id` on a given stream connection. A second guarantee covers the end of the preview: the buffered event, such as `agent.message`, is the last thing the connection delivers for that `id`.